`RegisterKey` begins with "Register" and `DisableKey` begins with "Disable", so the IAM wildcards `Create*`, `Update*`, and `Delete*` match neither one on Claude Platform on AWS. Both authorize writes to encryption key registrations: `RegisterKey` covers `POST /v1/organizations/external_keys` and `DisableKey` covers `DELETE /v1/organizations/external_keys/{id}`. A policy that must block all write routes under `/v1/organizations/external_keys` has to deny `RegisterKey`, `UpdateKey`, and `DisableKey`.